**The offline `.deb` and Anthropic's apt repository**

The offline `.deb` of Claude Desktop on third-party (3P), built for Ubuntu 22.04 or later on x64 and Arm, doesn't add Anthropic's apt repository to a device. As a result, the administrator delivers every new version. There are two ways to do that. You can repeat the offline install steps, which include downloading the package, checking its signature and installing it on each device. Or you can serve the package from an apt repository that you run yourself.